**Q: Which URL does Claude Code download its releases from?**

Since version 2.1.116, both Claude Code and its installer use this address:

```
https://downloads.claude.ai/claude-code-releases
```

It replaced the previous location on Google Cloud Storage, which was:

```
https://storage.googleapis.com/claude-code-dist-86c565f3-f756-42ad-8dfa-d59b1c096819/claude-code-releases
```

The host therefore moved from `storage.googleapis.com` to `downloads.claude.ai`, while the final path segment, `claude-code-releases`, stayed the same. The switch covered the application itself as well as the installer, so notes or scripts of yours that mention the Google Cloud Storage address describe the arrangement before 2.1.116.